**Test plan: two regression tests for a Python tool loop on the Claude API**

A tool loop receives a `tool_use` block (Claude's request to call a tool), runs the tool, and answers with a `tool_result` block. These two tests protect the places where such a loop touches data that Claude produced.

*Test 1: input handling survives a change in escaping.* Claude model versions differ in how they escape Unicode characters and forward slashes, so code that compares the serialized tool input as text can start failing after a move to a newer model. Give the handler two spellings of one input and require the same outcome:

```python
import json

plain = '{"route": "Zürich/Bern"}'
escaped = '{"route": "Z\\u00fcrich\\/Bern"}'

assert plain != escaped
assert json.loads(plain) == json.loads(escaped)
```

The first assertion shows why raw string matching on serialized input should never be used. The second shows the remedy: call `json.loads()` first and compare the parsed values.

*Test 2: the assistant message makes the round trip intact.* Use a recorded response that holds a `thinking` or `redacted_thinking` block along with a `tool_use` block. Pass it through the code that builds the follow-up request, then check two things:

1. The assistant message in the outgoing request equals the recorded one in its entirety.
2. The `tool_result` is appended after that message.

A failure on the first check predicts a production error. If an application alters the thinking blocks of the latest assistant message before sending them back after a tool call, the Claude API rejects the request with a 400 error stating that those blocks cannot be modified.